Check first whether your Model Context Protocol (MCP) server can be reached from the internet. If it can, a direct connection is the way to use it with Claude, through the Messages API MCP connector, the Claude Managed Agents MCP connector or a custom connector in claude.ai. The private case, where Claude has no route to the server, is what MCP tunnels address. That feature is available in Claude Enterprise and in research preview on Claude Platform, and a server that is already public doesn't need it.